**Our agent reads untrusted web pages. Worst case for vaulted tokens?**

*Say a page tricks our Claude Managed Agents agent into hunting through its files and environment for secrets. What could it actually find?*

It would not find the vaulted credentials, because they are never placed in the sandbox. Anthropic-side proxies add the secret only after a request has left, so code in the sandbox, including anything a prompt-injected agent writes, has nothing to read.

One path remains: a service that sends the secret back. Responses reach the sandbox unredacted, so an endpoint that echoes request headers, for example, would return the real credential to the agent. Close that gap by allowing only hosts you trust, which for an `environment_variable` credential means a careful `networking.allowed_hosts` list.